Per-message effort is a Claude API beta, `mid-conversation-output-config-2026-07-01`, for changing the effort setting partway through a conversation. The request adds to `messages` a `role: "system"` entry with `content: []` and `output_config: {effort: ...}`. Later turns use the new effort, and the messages cache avoids the invalidation that a top-level `effort` change causes. Supported models are Claude Fable 5.2 and 5.1, Claude Mythos 5.2 and 5.1, Claude Opus 5, 5.6 and 5.5, Claude Sonnet 5.6 and 5.5, and Claude Haiku 5.5 with thinking on.

```
{"role": "system", "content": [], "output_config": {"effort": ...}}
```